The research connector prompt in the cold-start-interview skill of Anthropic's corporate-legal plugin has Claude ask the user to connect a research tool before the first diligence extraction or consent. Claude explains the difference it makes: with no tool connected, every citation is flagged as unverified, and with one, citations are verified against a current database. In Cowork the tool is connected under Settings → Connectors. In Claude Code the user authorizes it when a skill prompts.